**Planning the org versus reporting on it in Claude Cowork**

Someone who needs a report on attrition, diversity, headcount, or org health wants a different tool from someone who is redesigning teams. In Claude Cowork, the Human Resources plugin offers one skill for each need. Report generation belongs to /people-report. Working out future headcount, designing the organization, and optimizing how teams are structured belong to /org-planning.